**Q: Do I need my own keyword router that detects "schedule" or "book" in the user's text and then triggers the calendar function for Claude?**

That routing step is unnecessary. On the Claude Messages API you send a `tools` array next to the user message, and the model determines whether to call a tool from two things: what the user asked and the tool's description. In Python, with `tools` holding your definitions:

```python
response = client.messages.create(
    model="claude-opus-5-6",
    max_tokens=1024,
    tools=tools,
    tool_choice={"type": "auto", "disable_parallel_tool_use": True},
    messages=[{"role": "user", "content": "Schedule a 30-minute sync with alice@example.com on Monday, March 30, 2026 at 10am."}],
)
```

Here `claude-opus-5-6` weighs the request against a description such as "Create a calendar event with attendees and optional recurrence." When it decides that a call is needed, the response has `stop_reason: "tool_use"`.